Kenji sent only a handful of messages to Claude this morning, yet he has used far more of his limit than he expected. He is a product manager, the messages carried long attachments, and he had turned the settings up.

Claude usage is counted in tokens, small units of text that Claude processes. Everything Claude does draws from the usage limit: reading the prompt, processing files, thinking and writing responses. Two settings in the model menu affect how fast the limit goes. The model determines what each token costs, and in general a more capable model costs more per token. Effort, the signal of how hard the model should work, affects how many tokens a task uses, so higher effort is more thorough but takes longer and uses limits faster. Kenji's attachments, his model and his effort level all contributed.